**I was going to put an expiry on every bootstrap response as a kind of heartbeat for the Claude for Office add-in. Good practice?**

It isn't. The `/claude-for-msft-365-install:bootstrap` command says not to set `bootstrap_expires_at` as a keepalive. That field is an epoch timestamp in the per-user JSON your bootstrap endpoint returns, and it makes the add-in re-fetch the config before the given time. If nothing in the response expires, that refetch is wasted.

The intended use is vending short-lived tokens. When your endpoint hands a user a token with a limited lifetime, set the field so the add-in re-fetches before the config goes stale. For a response with nothing that expires, omit it, and the config lasts until the taskpane reloads.